**Claude Tag: Claude as a member of a Slack channel**

Claude Tag is a Slack integration. Its purpose is to bring Claude into the channels where a team already talks, so that the assistant is reachable from inside the conversation. In those channels Claude appears under the handle `@Claude`.

Two properties define how the integration is arranged. The first concerns identity. Claude Tag runs `@Claude` as the organization's shared identity, which means that the `@Claude` people see in their channels represents the organization as a whole. The second concerns access. What `@Claude` has access to is configured by admins.

Use of Claude Tag is open to the people in the channel. Anyone in a channel can tag `@Claude` into a thread and assign it a task. A thread, in Slack, is the chain of replies attached to a message, and it is the place where the tagging happens.

These points divide responsibility in a simple way:

| Question | Answer in Claude Tag |
|---|---|
| Where does Claude run? | In the team's Slack channels |
| Under which handle? | `@Claude` |
| As whose identity? | The organization's shared identity |
| Who configures access? | Admins |
| Who can assign a task? | Anyone in the channel |

Claude Tag is offered on Team and Enterprise plans, so the arrangement described here applies to organizations on one of those two plans.